**Attach the key to a workspace: the CMEK step in detail**

Attaching a customer-managed encryption key (CMEK) to a Claude Platform workspace is permanent; the key can't be removed or replaced later. In the Claude Console:

1. Pick the workspace in the dropdown menu at the top of the Data retention page.
2. Choose the key under **Encryption key** and click **Save**.
3. Tick the checkbox stating you have read the CMEK documentation, then click **Confirm**.

**Workspace settings updated.** follows. When the key has taken effect, Anthropic's calls to it show up in your cloud provider's audit log.